Mei runs revenue operations at a developer tools company. A rep asks her whether a generated plan for a customer will reflect only the CRM record, or also product usage and community activity.

It is meant to draw on all of these. In the first step of the Common Room plugin's `generate-account-plan` command, found in Anthropic's `anthropics/knowledge-work-plugins` repository, Claude is told to follow the plugin's account-research skill to produce a complete account overview. The instruction is to pull everything available from these categories:

- first-party signals, meaning product signals
- second-party signals, meaning community signals
- third-party signals, meaning intent signals
- CRM data
- scores
- RoomieAI research, one of the kinds of research in Common Room's data

The word "available" matters for Mei's answer. The command asks for whatever exists for that account, so the overview covers as much as Common Room returns.